A nightly export job at an online marketplace pulls the organization's Claude events, and each response stops at exactly 100 rows even on busy days. The developer wants fewer round trips.

That number is the default of the `limit` parameter on the Activity Feed, the Compliance API's list of organization activity. Every response is capped at `limit` results, and the value can go as high as 5,000:

```bash
curl --fail-with-body -sS \
  "https://api.anthropic.com/v1/compliance/activities?limit=5000" \
  -H "x-api-key: $ANTHROPIC_COMPLIANCE_ACCESS_KEY" \
  -H "anthropic-version: 2026-10-21"
```

Rows come back newest first. When several activities share the same `created_at` timestamp, the activity ID breaks the tie. A day with more than 5,000 events still takes several requests.